# Troubleshooting Claude Code away from a local terminal

Each entry below relates to a change in Claude Code 2.1.269, released September 11, 2026. Check the installed version with `claude --version`.

**Shift+Enter does nothing over SSH.**
That release improved keyboard support over SSH and in terminals that Claude Code does not recognize. The condition was that the terminal answers the kitty keyboard query. Terminals that do so, with foot and Alacritty 0.16+ as examples, gained Shift+Enter and Ctrl+Shift shortcuts. Alacritty users should confirm that their version is 0.16 or later.

**I need a different output style in a cloud session.**
Use `/output-style [name]`. The command was added for listing and switching output styles, and it worked over Remote Control and in cloud and other headless sessions.

**I queued the wrong message in Claude Code on the web.**
Act before Claude reads it. Version 2.1.269 let users take back a queued message in a cloud session in three ways: remove it from the queue, press Esc, or press Up. The text then went back to the message box.

**A skill from claude.ai appears under a longer name.**
This is expected in cloud sessions. Skills synced from claude.ai were renamed to the form `anthropic-skills:<name>`, which matched Claude Desktop. The bare name continued to work when nothing else used it, so switch to the prefixed form if another item shares the name.

**An artifact database read no longer asks for approval.**
The missing prompt is intended when the read saves into the session scratchpad. The release changed those reads so that they stopped pausing for working-folder approval.